**Q: I've talked to Claude about my classes for months. The law-student plugin's setup will pull all that in automatically, right?**

It won't. According to the `cold-start-interview` skill of the `law-student` plugin (Anthropic's anthropics/claude-for-legal repository), setup builds a fresh study profile from your answers only. It does not read your personal Claude history, other conversations or the CLAUDE.md file in your home directory.

The current conversation is handled a little differently. If you mentioned something relevant earlier in it, such as a class or a bar date, the skill tells Claude to ask you before folding it in. The overall rule reads: "Nothing gets added to configuration unless the student types or approves it." Expect to supply your classes and dates during the interview itself.